**Mixing a trusted allergen checker with improvised helpers**

A meal-kit company has a Java backend and an agent configured over months to spot allergens in ingredient lists. The next big job, reviewing next quarter's menus, should use that agent for allergens while other helpers handle one-off tasks like tallying prep times.

Workflow runs in Claude Managed Agents (beta, header `managed-agents-2026-04-01`) allow both kinds of agent. A workflow is a program the agent writes to run many agents and merge their results. An *inline agent* is one the program defines itself, which suits the tallying. A *predefined agent* is one you list in the `predefined_agents` list of `workflows`, inside the agent's `multiagent` block. In the Java SDK that list is `predefinedAgents`, as it is in PHP. C# and Go call it `PredefinedAgents` in `Workflows`. The developer adds the allergen checker to `predefinedAgents`.